Anneke manages access for a university's Claude Enterprise organization, where researchers, teaching staff, and administrators each have their own custom role. She wants to know whether the security check on uploaded add-ons is all-or-nothing or whether she can decide by group.

Skill and plugin scanning, which checks third-party skills and plugins for malicious content, offers two levels of control. Switching it on in organization settings applies it to the entire organization. An organization that uses custom roles can then define more precisely who it applies to. When Anneke creates or edits a custom role, she turns on the **Skill and plugin security scanning** capability for each role that should have access to skill scanning, such as her researcher role.